"No relevant quotes found." is the reply a prompt can tell Claude to give when a document contains nothing pertinent to the task. That instruction sits in the first of two numbered steps, where Claude extracts the exact passages most relevant to the job. The second step has Claude do the analysis, refer to each passage by its number, and rely on nothing beyond the extracts. Together the steps form the quote-grounding prompt pattern, used to reduce, though not eliminate, hallucinations (false or context-inconsistent output).